**Q: We're building a little video class app on the Zoom Video SDK for Web, and I'd love to mirror the video, feature the instructor, and grab a still image. Is any of that built in?**

All three are methods on the Stream object, which you get from `VideoClient.getMediaStream()` after joining. The API reference in the partner-built Zoom plugin lists `mirrorVideo(enable)` for mirroring video and `spotlightVideo(userId)` for spotlighting a user; both return an `ExecutedResult`. For the still image, `screenshotVideo(userId?)` takes a screenshot of video and returns `Promise<Blob>`. Its `userId` parameter is optional, whereas `spotlightVideo` requires one.

```typescript
stream.mirrorVideo(true);
stream.spotlightVideo(userId);
const image = await stream.screenshotVideo(userId); // Blob
```